**Q: Everyone talks about agents doing the same work faster. Does the 2026 State of AI Agents Report see anything beyond that?**

It does. The report, published on claude.com, predicts that as organizations mature their agent deployments, efficiency gains will open up categories of work that weren't economically viable before. Its examples are comprehensive competitive analysis, continuous documentation and proactive customer outreach. The report also forecasts that the organizations capturing the most value in 2026 will be pursuing opportunities that exist only because efficiency gains compound. These are the report's predictions drawn from its findings, not survey percentages, and they rest on its view that both speed improvements and cost savings create room for new work.